An interior design assistant on `claude-sonnet-5-6` rewrites its system prompt whenever a client picks a new room. Replies still arrive, because the app sends the beta header `thinking-binding-controls-2026-08-01` with adaptive thinking and `prefix_mismatch_behavior` set to `"drop_block"`. Its Claude API responses now contain entries like this in `input_transformations`:

```json
{"type": "thinking_dropped", "path": "messages.1.content.0", "reason": "prefix_binding_mismatch"}
```

The entry says that the thinking block at `path` failed the prefix check, which tests whether the content before a block still matches what the block recorded. It did not match, so the block was dropped and that reasoning was lost with no error.

This one is the developer's to fix by finding what the code changed. The change lies before the first block listed, and here the rewritten `system` prompt is the place to begin. The long-term fix is code that only appends to the conversation.